The Enterprise Frontier Safeguards (EFS) public beta came with several ways to get started. Anthropic said eligible customers would be notified with instructions. Its developer docs cover how to set EFS up, and a security whitepaper explains how the architecture works. Customers can also deploy EFS through consulting partners such as Accenture, Deloitte, KPMG and PwC.